An open-ended report in a Slack thread that nobody can close is the result of a task with no verifiable end state. This follows from how Claude Tag organizes work: after a person tags Claude in from Slack, the task runs in its own thread, and closing that thread depends on someone confirming completion. With nothing to confirm, the person who asked is left deciding what to do with the output, and the thread stays open until they do.